**My parser assumes Unix epoch integers for the invite's created and expiry times, and it's crashing. What format are they?**

They are strings, not integers. The Claude API's Create Invite endpoint (POST `/v1/organizations/invites`) returns timestamps as RFC 3339 datetime strings, a standard text format for a date and time. `invited_at` records when the invite was created and `expires_at` records when it expires. The example response shows:

```json
"invited_at": "2024-10-30T23:58:27.427722Z",
"expires_at": "2024-11-20T23:58:27.427722Z"
```

Both example values include fractional seconds, so use a parser that accepts them. A third timestamp, `accepted_at`, indicates when the invite was accepted. It uses the same RFC 3339 format but may also be null, so your code needs to handle that case.